**Q: New to this API. How can I tell from a requester entry whether someone's connector request was answered, and when?**

Three fields in each List Connector Request Requesters entry (beta Connectors API, Claude Enterprise organizations only) cover this. Start with `status`: it reads `pending` until a decision is made, and after that it is `approved` or `denied`.

For the time, read `resolved_at`, an RFC 3339 datetime string giving the moment the request was decided. It is null for as long as the request is `pending`.

To know which decision it was, read `resolution_id`, an ID prefixed `rsln_`. It works like the `resolution_id` on a Connector Request and is null in the same cases as there. Entries answered by the same decision share the value.